Why did the subagents stop when only the coordinator was meant to pause? In a Claude Managed Agents (beta) multiagent session, the likely cause is a `user.interrupt` sent without `session_thread_id`. That form reaches every thread that has not been archived, so delegated work halts alongside the primary thread. Agents with dynamic workflows enabled have a further catch: addressing the interrupt to the primary thread does to open workflow runs, and to the threads in them, exactly what the unaddressed form does.